**Test first, then reimage: removing the DNS proxy from AKS nodes**

Reimaging nodes interrupts any commands that self-hosted Claude Managed Agents sessions are running, although their `/workspace` files survive. That is the effect of updating an existing AKS pool to disable LocalDNS, the node-level DNS proxy that keeps `closed` and `gateway` sandboxes from starting when they can reach it. Update a pool when the test in the release archive's documentation finds LocalDNS on, using `az aks nodepool update`. New pools get the setting at creation with `az aks nodepool add`. Both commands take Microsoft's LocalDNS template, saved as `localdns.json` with top-level `mode` set to `Disabled`, through this flag:

```bash
--localdns-config ./localdns.json
```